**Q: Are async tools for Claude Managed Agents generally available yet? We use AWS for some workloads and Google Cloud for others, and I need to know whether a special header is involved.**

They are still in beta, and requests require the beta header `managed-agents-2026-04-01`. Async tools, which let the agent keep working and answer messages while its tool calls run, are offered in beta on three platforms: the Claude API, Claude Platform on AWS, and Claude Models on Google Cloud (Anthropic managed). Both of your clouds are covered through those offerings. Support is limited to select models, and the lists differ slightly: Claude Platform on AWS omits Claude Mythos 5.2, Claude Mythos 5.1 and Claude Mythos 5, which the other two platforms include.